**Q: Wallet list cleanup in TRES: anything to spot empty or unnamed wallets?**

The Organization Wallets report, type `INTERNAL_ACCOUNTS`, is the export for that. The analysis playbook used by the `tres-report-analyzer` skill in the TRES Finance plugin for Claude Code instructs Claude to check its `raw_data` tab for wallets with a zero balance and wallets missing a name.

The same checklist asks for the total wallet count with a breakdown by type, the total fiat value across all wallets, and active vs. inactive wallets. It also covers platform distribution, meaning how many wallets exist per chain, and recently added wallets, identified by the Added Date column.